**Amazon Bedrock model access for Claude Code GitHub Actions**

Amazon Bedrock can serve inference for Claude Code GitHub Actions (selected with `use_bedrock: "true"`) once access to Claude models has been granted. Cross-region inference profiles add a condition: they need access granted in every region of their region group. Model IDs that begin with `us.` are examples of such profiles, so a workflow that uses one needs Claude model access in all regions of that group and not only in the region set in the workflow.